The Model Context Protocol (MCP) client configuration on a personal machine deserves a review of each server it contains. A user should recognize every entry and remove the servers no longer in use. Each one that stays should come from an identifiable publisher and have its version pinned. A server that needs nothing from the machine should run remotely and not as a local process, since a local process runs with the access of the user's account.